A logistics company's route-planning agent can ask another model for guidance in the middle of a task. A developer is writing a review screen for dispatchers and has assumed that every piece of guidance will arrive as readable text that he can print beside the route.

The capability is the advisor in Claude Managed Agents, which a session consults mid-turn. It is set inside the `multiagent` configuration, with `model` naming the advisor's model:

```
advisor: {type: "enabled", model}
```

Two properties affect his screen. The feature uses consultation threads, so those are what the review screen has to account for. Delivery is either plaintext or redacted, which means readable text is only one of two possibilities. He builds the display with both cases in mind, showing the text for plaintext delivery and a simple placeholder of his own for redacted delivery.